`server_tool_results` is one of the `web_fetch.url_sources` attributes in the Anthropic Terraform provider's `anthropic_beta_bedrock_agent` resource, a Managed Agents agent on Amazon Bedrock. It determines which of the `web_search` and `web_fetch` tools' results contribute URLs that `web_fetch` may fetch. It accepts "all" (the default), "none", or an `only` or `except` list, and every name in a list must be "web_search" or "web_fetch".

```terraform
url_sources = {
  server_tool_results = {
    only = { tools = [{ name = "web_search" }] }
  }
}
```